A new associate on a corporate legal team asks why she can't simply run a proposed system against the team's saved list of regulations. The list was correct when it was written, after all.

Anthropic's claude-for-legal repository gives a worked example in the aia-generation skill of its AI Governance plugin, which runs AI impact assessments. The skill calls it a common failure mode. The saved regulatory footprint lists the EU AI Act, GDPR and NYC Local Law 144, while the use case is a hiring system being deployed into Illinois and Colorado. With no entry for either state, iterating over the footprint silently misses Illinois AIVIA, the new Colorado AI Act deployer obligations, and the BIPA implications of any biometric component. Nothing signals the gap, so the skill's instruction to Claude in that case is to re-derive the applicable regimes.